`no domain is permitted` fills the logs of a rock climbing route guide. Its weather helper still has its web tools, but not one lookup succeeds.

In a Claude Managed Agents multiagent session (beta, header `managed-agents-2026-04-01`), a `url_not_allowed` error with that text on every `web_search` or `web_fetch` call means the combined `allowed_domains` lists have no domain in common. A host must be covered by every list that applies. If the session's agent allows only `example.com` and the helper allows only `example.org`, nothing qualifies. The tool is not removed: it stays available to the helper, and the tool description tells the model about the condition.

To avoid this, keep the `allowed_domains` of each agent in the `predefined_agents` list of `subagents` inside the session agent's list. Here that means adding `example.org` to the session's agent or pointing the helper at a covered host such as `weather.example.com`.